A bike-share operator's repair-ticket triage tool calls Claude all day. The developer has an account with a monitoring vendor and an API key from that vendor, and wonders where in the Claude setup that key is supposed to go so the vendor starts receiving activity.

It goes into a *destination*, the object that OpenTelemetry export on the Claude API uses. A destination gives the API two pieces of information: the OTLP endpoint of the observability platform, and how to authenticate with that endpoint. To receive spans for model requests and tool uses, the organization has to add one.

Before starting, the developer should have the endpoint's credentials ready; the vendor's API key is a typical example. Someone with the admin role in the Claude Console organization then adds the destination on the OpenTelemetry settings page, at https://platform.claude.com/settings/opentelemetry.